**Q: Which SDK class handles SigV4 signing for Claude on `bedrock-mantle`? I thought overriding the base URL on the normal client was enough.**

Overriding the base URL isn't enough for SigV4, AWS's request-signing scheme. The standard client pointed at Claude in Amazon Bedrock authenticates with bearer tokens only. Signed requests to the `bedrock-mantle` endpoint require the SDK's Bedrock Mantle client, and its name depends on the language:

| Language | Use |
| --- | --- |
| Python, TypeScript | `AnthropicBedrockMantle` |
| C# | `AnthropicBedrockMantleClient` |
| Go | `bedrock.NewMantleClient()` |
| Java | `BedrockMantleBackend` |
| PHP | `MantleClient` |
| Ruby | `Anthropic::BedrockMantleClient` |
| Rust | `bedrock_mantle::Client` |

A Python service, for example, would create `AnthropicBedrockMantle(aws_region="us-east-1")`. Java differs in shape: `BedrockMantleBackend` is a backend that you hand to `AnthropicOkHttpClient.builder()`.